**We're a Go and Java shop. I heard the tool runner for Claude is a Python-only thing. True?**

That's mistaken. The tool runner, which runs the Claude API tool-use loop of calling the API, executing tools and appending results, has an entry point in both of your languages and in others. Each one sits under the client's beta namespace:

| SDK | Call |
|---|---|
| Go | `client.Beta.Messages.NewToolRunner()` |
| Java | `client.beta().messages().toolRunner()` |
| Python | `client.beta.messages.tool_runner()` |
| TypeScript | `client.beta.messages.toolRunner()` |
| PHP | `$client->beta->messages->toolRunner()` |
| C# | `client.Beta.Messages.ToolRunner()` |

Watch the spelling when you port code. Go uses a `New` prefix, Java chains method calls with parentheses, Python is snake_case, and C# capitalizes each part.